**The three categories of cookies on Anthropic websites**

Anthropic sorts the cookies used on its websites into three categories: Necessary, Analytics and Marketing. The Anthropic Privacy Center publishes a table for each, giving every cookie's name, purpose, domain, lifespan and whether it is first or third party. These tables may be updated from time to time. For more on how and why cookies are used, Anthropic points readers to its Cookie Policy.

*Necessary cookies* supply the basic functionality of Anthropic's Services. Authentication, security and site preferences all fall here, and the site preferences include the cookie opt-out preference itself. This is the one category that cannot be refused.

*Analytics cookies* are not needed to deliver the Services, but they enhance how the Services perform. Typical uses are analyzing website traffic or performance and understanding how a visitor interacts with the website or the Services.

*Marketing cookies* are likewise not needed to deliver the Services. Their job is to help market the Services more effectively to users whom Anthropic, its service providers and its business partners believe may be interested. They have two further uses: they help provide aggregated reporting, and they help Anthropic know when marketing content has been shown to a user.

The dividing line between the first category and the other two is whether the Services depend on the cookie. Necessary cookies provide basic functionality, while analytics and marketing cookies are both described as not necessary, one kind serving performance and the other serving promotion.